A wedding-stationery shop runs one agent session per couple to lay out invitation wording and guest-address sheets. Its developer currently pulls every file in the account and guesses ownership from filenames.

Claude Managed Agents (beta) lets the Files API do that sorting. Call the list operation with `scope_id` set to the session's ID to get the files that session produced, then download each one by its file ID. The parameter is spelled `scopeId` in Java, `scopeID` in PHP and `ScopeID` in C# and Go.

One condition applies: filtering by `scope_id` requires the `managed-agents-2026-04-01` beta header on the list request itself. For that reason the SDK and CLI calls go through the `beta` namespace and pass the header explicitly. In Python:

```python
files = client.beta.files.list(scope_id=session.id, betas=["managed-agents-2026-04-01"])
```